**`ANTHROPIC_SMALL_FAST_MODEL_AWS_REGION`**

`ANTHROPIC_SMALL_FAST_MODEL_AWS_REGION` is an optional environment variable that overrides the AWS region for Claude Code's small/fast model. It applies to both Amazon Bedrock and Mantle. On Bedrock it has a prerequisite: the variable has no effect unless `ANTHROPIC_DEFAULT_HAIKU_MODEL` is set, or the deprecated `ANTHROPIC_SMALL_FAST_MODEL`. This Bash or Zsh line sets the override to `us-west-2`:

```bash
export ANTHROPIC_SMALL_FAST_MODEL_AWS_REGION=us-west-2
```